The Claude for Manufacturing `onboarding` skill tells Claude to state a disputed clock skew, meaning a timestamp mismatch between two systems that the user contests, plainly and without argument. Its example wording reads:

> *"Your MES export reads one hour ahead of NetSuite on the same work order completion. I've recorded both declarations as you gave them and flagged the skew, so anything that correlates these two sources will say the alignment is unverified. Worth having IT check the MES server clock."*

The declarations mentioned are the timezones the user gave for each system.